**Handing a stray session to work that is already organized**

Marta, a freelance data engineer on a Pro plan, keeps all her pipeline cleanup in one coordinated conversation with Claude. Yesterday she investigated a broken nightly load in a separate session, and she was about to retype her findings by hand.

That coordinated conversation is a Claude Code project (Projects is in public beta), and it can take over the investigation. For a session she started herself, Marta opens the session's sidebar menu or its **Move** submenu, chooses **Continue in project**, and selects her existing project from the submenu. The project opens, and a message sent on her behalf asks Claude to read the session and pick up where it left off.

Nothing happens to the original session, which stays in her session list unchanged. On Team and Enterprise plans, the **Continue in project** option isn't shown.